An engineer at a used-textbook marketplace has a working live feature: Claude searches the web for an edition, opens the publisher's page, and returns a clean record. She now has 30,000 listings to backfill and worries that bulk mode will run tools by some different mechanism.

She can submit the work through the Message Batches API, the asynchronous way to send many Messages requests together. Server tools such as web search and web fetch are executed by a server-side agentic loop, and the batch worker runs the same loop that the synchronous Messages API runs. The search-and-fetch cycle happens on the server in both cases.

Two differences remain. A batch turn can run more iterations before it returns `stop_reason: "pause_turn"`, and the batch worker throttles `web_search` per organization, retrying throttled requests automatically.